**An automated dependency update wants to bump our Anthropic SDK. We call Claude Opus 4.6 via Bedrock. Merge it?**

Hold off. For Claude models numbered 4.6 or lower on Amazon Bedrock, an app that goes through an Anthropic SDK should remain on the SDK version it runs today. The latest SDK defaults to API version `2026-10-21`, which those models don't support on Bedrock, and requests that send it can come back as 400 errors.

Declining this one update isn't enough, though. Pin your current version in the place where the SDK gets installed. Without a pin, a later install could upgrade you to a release that sends the unsupported version, even if nobody changes the application code.